"Do I have to write all of these notes myself, and will Claude read every one of them each time?" A doctoral student in immunology asks this while collecting background on her thesis chapters, her cell lines and her supervisor's feedback into one place for Claude.

With a folder of context files, the writing is shared: both she and Claude write the files. Reading depends on where the folder lives. In general, Claude reads a file when the task needs it, so a question about chapter two can draw on the chapter-two notes without the rest. A Claude project is the exception. There, Claude can read all of the files in every chat.

The other two locations for such a folder are a connected third-party cloud drive and a folder on her computer. In either of them, files take up little room in Claude's context until they are used.